Account data, preserved records, and search terms in request URLs are not covered by a Claude Enterprise customer-managed encryption key (CMEK). Account data includes the names, email addresses, profile pictures, and device names of users in the organization. Preserved records are specific records that Anthropic can keep in three narrow cases. Some searches send the typed terms in the request URL, so those terms might be recorded in logs outside the customer's key.